**Reselling Claude API access. Could someone show the whole Python flow, from signing up a customer to sending a request on their behalf?**

It takes two calls in the Python SDK. The first registers the customer as a user profile; the second passes that profile's ID to Messages as `user_profile_id`.

```python
profile = client.user_profiles.create(
    name="Example Corp",
    access_type="passthrough",
    external_user_details={"reference_id": "cust-123"},
)
message = client.messages.create(
    model="claude-opus-5-6",
    max_tokens=16000,
    messages=[{"role": "user", "content": "Hello"}],
    user_profile_id=profile.id,
)
```

Run the first call once per customer and keep `profile.id`, since creation isn't idempotent. Include the ID on every request for that customer: requests with no profile aren't attributed to anyone. Creating profiles takes a Developer API key or a `workspace:developer` token, not an Admin API key.